**How often must a customer click "approve" when their Claude organization pays for usage in my app? Per session? Per request?**

**Answer:** Neither. Linked billing, in beta on the Claude API, takes one approval from each customer. When the customer approves your OAuth app, a connection is created between their Claude organization and one of your user profiles, which are the records in your own organization that represent customers.

Everything after the approval happens in your back end. It sends requests as your own operator service account, which is one of the things you set up on the app beforehand, and names the customer's user profile. Naming that profile is what bills the request to the customer. Try the whole flow first against a second organization that you own.